Dependency security analysis, which means checking the packages a software project relies on for security problems, can be brought into Claude Code through a connection to Sonatype's software supply chain intelligence platform. That connection runs over MCP, and the Claude marketplace plugin that supplies it is named Sonatype Guide.